For variance slides delivered as a real .pptx, with charts that stay editable and the team's own master layout, Claude Cowork uses the connector that also reads the variance workbook: Microsoft 365. If last quarter's deck and the brand template sit in a shared FP&A (financial planning and analysis) folder, the connector that pulls them into the Cowork task is Google Drive.